A security-minded reviewer finishes a first pass on a pull request to the Anthropic SDK for Ruby with three draft comments. One warns that an application could expose its own credentials. Another says lowercasing a header name might depend on the locale. The third questions a small data class defined inside the library. Before posting, he checks `REVIEW.md` in anthropics/anthropic-sdk-ruby.

The file tells reviewers not to report what an application can do to its own process, credentials or telemetry, so the first comment goes. The repository's own rules say not to report `String#downcase` on a header name as sensitive to the locale, which removes the second. They also say not to report a `Data.define` or `Struct.new` that `private_constant` or an `Internal` namespace hides from users. The class in question is marked `private_constant`, so he drops the third comment as well.